Claude Sonnet 4.5 and Claude Sonnet 4 remain in the price list of the Message Batches API although both are retired. Each is shown at $1.50 / MTok for input and $7.50 / MTok for output, where MTok means million tokens. Claude Sonnet 4.5 is retired except on Amazon Bedrock (bedrock-runtime), and Claude Sonnet 4 is retired except on Claude Models on Google Cloud (Google managed).